**Is tool result clearing all-or-nothing? My agent uses a text editor and web search, and I want the search results to stay around.**

You can exempt individual tools. The `clear_tool_uses_20250919` strategy, which removes older tool results as part of the Claude API's context editing beta (header `context-management-2025-06-27`), accepts an `exclude_tools` option. Its value is a list of tool names, and tools on that list are kept out of clearing. For a web search tool named `web_search`, pass this to `client.beta.messages.create` in Python:

```python
context_management={
    "edits": [
        {
            "type": "clear_tool_uses_20250919",
            "exclude_tools": ["web_search"],
        }
    ]
},
```

The list holds the tool's name, `web_search`, as opposed to its type, `web_search_20250305`.